An API key is only one of the things that a cURL call to the Claude Messages API puts in its headers. The call also names a version, written as the date `2026-10-21`, and announces that its body is formatted as `application/json`. The date is the value of `anthropic-version`, and the body format is the value of `Content-Type`. Written as `curl` options, the pair is:

```
-H "anthropic-version: 2026-10-21"
-H "Content-Type: application/json"
```